Someone with delegate access to a shared mailbox in Microsoft 365, either the full mailbox or particular folders, can ask Claude to search it from a work or school account. Claude can only read there. Messages kept in the person's separate Online Archive (In-Place Archive) mailbox will not appear, since email search in Claude's Microsoft 365 connector doesn't extend to it. The read-only access to shared mailboxes comes from the `Mail.Read.Shared` permission.